Unfinished multipart uploads can be listed across the whole bucket by an IAM role in Enterprise Frontier Safeguards (beta) customer-owned storage on Amazon S3. The same role reads the bucket's configuration and the inventory reports under `inventory/`. It lists `slab/`, `media/`, `slab-manifest/`, and `inventory/`, and for objects in the first three it reads, writes, and adds delete markers, yet it never removes an object version. With `kms:GenerateDataKey` and `kms:Decrypt` on the bucket's KMS key, this is the role whose name ends in `maintenance`.